`/my-account` gives an account overview within the SearchAtlas Toolkit plugin on the Claude marketplace. The command lists all OTTO projects, brand vaults, Google Business Profile (GBP) locations, PPC campaigns, content artifacts and AI visibility projects across the user's SearchAtlas account. A quota summary is part of the overview as well.